Up to 5 per day on Pro, up to 15 per day on Max, and up to 25 per day on Team and Enterprise: these are the daily run limits Anthropic announced on April 14, 2026 for routines, the configure-once automations in Claude Code. Going past a daily limit is possible with extra usage. The daily caps apply in addition to subscription usage limits, which routines consume just as interactive sessions do.